**Our claude.ai admin says one team's project now exists twice, once archived and once live. Did something get duplicated by mistake?**

If the team upgraded the project, two entries is the expected result. claude.ai has two kinds of project: classic projects and projects in the new projects experience. An upgrade archives the original classic project and creates a second one, the upgraded project, in the new projects experience. The upgraded project has its own ID, different from the classic one.

No field links the two IDs, so a script can't look up one from the other. If you use the project tag endpoints (in beta, header `ce-project-tags-2026-10-09`), both IDs work, but new work runs in the upgraded project. Get its ID from its claude.ai URL or from a project listing.